# Runbook: changing the tools on a Claude Managed Agents agent

**Scope.** This procedure covers edits to `tools`, `mcp_servers` or `skills` on an agent in Claude Managed Agents (beta), with the Python SDK. Archived agents are out of scope, as the API rejects updates to them.

**Build the complete array.** All three fields work by full replacement: whatever array is sent becomes the stored array. Adding one tool means sending the existing tools plus the new one. The call below leaves the agent with only the pre-built toolset, and any custom or MCP tools it held are gone.

```python
updated_agent = client.beta.agents.update(
    agent.id,
    version=agent.version,
    tools=[{"type": "agent_toolset_20260401"}],
)
```

Sending `tools=[]` or `tools=None` clears the field entirely.

**Check custom tool policies.** Every custom tool in the request needs its `permission_policy`, or the policy returns to `always_allow`. This applies to session updates as well as agent updates. When the array was assembled from tools read earlier, confirm that the field survived into the request.

**Leave unrelated fields out.** Omitted fields are preserved, so a prompt edit has no reason to resend `tools`:

```python
updated_agent = client.beta.agents.update(
    agent.id,
    version=agent.version,
    system="You are a helpful coding agent. Always write tests.",
)
```

**Choose conditional or unconditional.** Both calls above pass `version=agent.version`, so they apply only while the agent is still at that version; run in sequence, the second needs the version returned by the first. Dropping the argument, as in `client.beta.agents.update(agent.id, description="Writes and reviews code.")`, applies the change unconditionally.

**Record the result.** An update that changes the configuration generates a new version, available as `updated_agent.version` on the returned agent.